**Upgrade checklist: `Type` properties in the Claude C# SDK, v12 to v13**

Version 13 of the `Anthropic` package uses Claude API version `2026-10-21` and removes the single-member enums behind required properties that allow one value. Those properties are now a `JsonElement` that the constructor populates, matching how `TextBlockParam.Type` behaved already. Look mainly at `Type` on classes under `Anthropic.Models.Beta`: `Agents`, `DeploymentRuns`, `Deployments`, `Dreams`, `Environments`, `MemoryStores`, `Sessions`, `UserProfiles`, and `Vaults`.

**Remove the property from initializers.**

```csharp
// Before
new BetaManagedAgentsTextBlock
{
    Type = BetaManagedAgentsTextBlockType.Text,
    Text = "Hello Claude!",
};

// After
new BetaManagedAgentsTextBlock { Text = "Hello Claude!" };
```

**Use the shorter constructors where they fit.** When a class ends up with exactly one required property, it gains a constructor for that property, so `new BetaManagedAgentsTextBlock("Hello Claude!")` is valid. With no required properties remaining, the call takes no arguments: `new BetaManagedAgentsAlwaysAllowPolicy()`.

**Compare strings when reading.**

```csharp
// Before
if (message.Type.Value() == BetaManagedAgentsAgentMessageEventType.AgentMessage) { }

// After
if (message.Type.GetString() == "agent.message") { }
```

**Leave union handling alone.** `TryPick*`, `Switch`, and `Match` are the same in v13 and remain the way to distinguish one variant of a union from another.

**Keep optional enums, and rename two.** Optional properties such as `BetaManagedAgentsGlobToolConfigParams.Type` still use an enum. Two of these enums are called something else in v13:

| v12 | v13 |
| --- | --- |
| `BetaManagedAgentsBashToolConfigParamsType` | `Anthropic.Models.Beta.Agents.Type` |
| `BetaPackagesType` | `Anthropic.Models.Beta.Environments.Type` |